Priya leads a small team planning a Windows desktop app for online tutoring. She wants a Zoom call to appear inside her own interface, but she cannot tell how much of the video drawing her team should take on. The Zoom plugin in Anthropic's knowledge-work-plugins repository, under `partner-built/zoom-plugin`, has a Meeting SDK (Windows) skill with a decision guide for this choice. It lays out three ways to build a custom meeting UI. In SDK-Rendered, built on `ICustomizedVideoContainer`, the SDK draws the video and the app arranges the layout. In Self-Rendered, built on `IZoomSDKRenderer` plus raw data, the app receives raw YUV420 frames per participant and draws them itself. Hybrid runs both together in one application. All three require Custom UI mode, enabled with `ENABLE_CUSTOMIZED_UI_FLAG`. Priya can match her requirements against the guide's conditions for each option before anyone writes rendering code.